After every outreach campaign, a sales development manager faces an inbox of mixed answers: some interested, some annoyed, some asking to talk later. Sorting them and writing back in a way that sounds like each seller takes most of her morning.

OpusClip, the AI video clipping platform whose B2B revenue team builds its workflows with Claude Code, was building toward an agent for this job. As its Claude Code case study describes it, the agent triages inbound campaign replies in two steps. It classifies the intent of each reply, and it drafts a response in the voice of each AE (account executive). The agent was one of three proactive use cases the team was pursuing as it moved away from workflows that wait for a slash command or a scheduled report.